# Workshop handout: three stations, three Anthropic SDKs

Each table in the room has a different language. At every station the goal is identical: send "Hello, Claude" as a user message to Claude Opus 5.6 with a 1024-token limit, then print the result. Rotate after ten minutes.

## Station 1: Ruby

Add the RubyGems gem with `bundle add anthropic`.

```ruby
require "anthropic"

client = Anthropic::Client.new
message = client.messages.create(
  model: Anthropic::Model::CLAUDE_OPUS_5_6,
  max_tokens: 1024,
  messages: [{ role: "user", content: "Hello, Claude" }]
)
puts(message.content)
```

Notice that the token limit is written in snake case and that the reply sits in `message.content`.

## Station 2: PHP

The Packagist package goes in together with Guzzle 7: `composer require "anthropic-ai/sdk" "guzzlehttp/guzzle:^7"`.

```php
<?php

require 'vendor/autoload.php';

use Anthropic\Client;
use Anthropic\Messages\Model;

$client = new Client();
$message = $client->messages->create(
    model: Model::CLAUDE_OPUS_5_6,
    maxTokens: 1024,
    messages: [['role' => 'user', 'content' => 'Hello, Claude']],
);
print_r($message->content);
```

These are named arguments, and the limit is now `maxTokens`.

## Station 3: C#

Install the NuGet package with `dotnet add package Anthropic`.

```csharp
using Anthropic;
using Anthropic.Models.Messages;

var client = new AnthropicClient();
var message = await client.Messages.Create(new()
{
    Model = Model.ClaudeOpus5_6,
    MaxTokens = 1024,
    Messages = [new UserMessageParam { Content = "Hello, Claude" }]
});
Console.WriteLine(message);
```

No role string appears here, because the message is a `UserMessageParam`. The call is awaited, and two namespaces are imported.

## Before you leave

Write down where each station finds the model constant. Ruby spells it out as `Anthropic::Model::CLAUDE_OPUS_5_6`, PHP imports `Anthropic\Messages\Model` first, and C# writes `Model.ClaudeOpus5_6`.